**Recipe cards: five clients for Claude Models on Google Cloud (Anthropic managed)**

Every card gives an install command and the code that yields a client for the Anthropic-operated Claude API on a Google Cloud project. The clients are in beta, and the latest SDK release is the one to use.

**Rust.** Turn on the `anthropic` crate's `google-cloud` feature with `cargo add anthropic --features google-cloud`.

```rust
let client = anthropic::platforms::google_cloud::Client::from_env()?;
```

**Ruby.** Install the SDK together with Google's auth gem: `gem install anthropic googleauth`.

```ruby
client = Anthropic::GoogleCloudClient.new
```

**PHP.** Like Ruby, PHP needs a Google auth library, so run `composer require anthropic-ai/sdk google/auth`. The class is simply `Client`, and the namespace identifies the platform.

```php
use Anthropic\GoogleCloud\Client;

$client = new Client();
```

**C#.** Add the platform's own package with `dotnet add package Anthropic.GoogleCloud`. The class name ends in `Client`.

```csharp
using Anthropic.GoogleCloud;

var client = new AnthropicGoogleCloudClient();
```

**TypeScript.** Its package is also dedicated: `npm install @anthropic-ai/google-cloud-sdk`. Here the class name has no `Client` suffix.

```typescript
import { AnthropicGoogleCloud } from "@anthropic-ai/google-cloud-sdk";

const client = new AnthropicGoogleCloud();
```

**A note for Go users.** The Go client is made by a function that can fail. After `go get github.com/anthropics/anthropic-sdk-go/v2`, import `github.com/anthropics/anthropic-sdk-go/v2/googlecloud` and call `googlecloud.NewClient(ctx, googlecloud.ClientConfig{})`, which hands back a `*googlecloud.Client` and an error. All imports of the SDK must share that `/v2` path, since mixing it with the bare module path doesn't compile.